A network architect is sketching how her company's Slack assistant reaches the outside world. She draws one arrow for all outbound traffic, covering calls to an internal HTTP API as well as branch pushes to GitHub.

For Claude Tag in an Anthropic-hosted environment, the sketch needs two arrows. Each Slack thread runs in its own sandbox, and most requests leave that sandbox through Agent Proxy, the network layer between the sandbox and any external host. GitHub API requests and git operations are the exception: they go through a separate GitHub proxy instead.

The call to the HTTP API belongs on the Agent Proxy arrow, and the push belongs on the GitHub proxy arrow. This layout describes Anthropic-hosted environments. Sessions in a self-hosted environment run on runners inside the organization's own network.